**Q: We close the books monthly but also reconcile every day, and our positions span several asset classes. Am I right that the gl-reconciler component in Claude's GL Reconciler plugin fits both schedules?**

Yes. The `gl-reconciler` component of the GL Reconciler plugin is meant for daily or month-end reconciliation runs. It reconciles the general ledger to the subledger across asset classes for a trade date. A run has three parts: it finds breaks (places where the two ledgers disagree), it traces the root cause of those breaks, and it routes the exception report for sign-off. The plugin's listing presents `gl-reconciler` separately from its four skills, which are `audit-xls`, `break-trace`, `gl-recon` and `xlsx-author`.